A warehouse inventory assistant defines a function for adjusting stock counts, and the developer marks it `strict` so that the arguments will match the declared schema. He is now testing the assistant on Claude through an official OpenAI SDK. His handler does no validation of its own, because it trusts that setting.

That trust doesn't carry over. Claude's OpenAI SDK compatibility layer, the feature that lets OpenAI SDK code reach the Claude API, ignores the `strict` parameter for function calling. The tool use JSON, meaning the arguments generated for the function, is therefore not guaranteed to follow the supplied schema.

When the handler depends on conforming arguments, the right choice is the native Claude API with structured outputs, which provides schema enforcement. The compatibility layer remains suitable for comparing model capabilities, provided he treats the returned arguments as unenforced.